**RS256** is the value to pick under **ID token signing algorithm** when a Sign in with Claude (beta) app should stop receiving ES256-signed ID tokens. The person making the change needs the Admin role in the Claude Console organization. They open the app from the OAuth apps page at https://platform.claude.com/customers/oauth-apps, go to its **Settings** tab, choose the value, and click **Save changes**.